Permission to link an AWS account, Google Cloud project, or Azure subscription in the Verification Portal is limited to certain Anthropic roles. If other organizations are linked to yours in the portal, you must hold a qualifying role in each of them as well as in your own. The qualifying roles are Admin, for the Claude Console, and either Owner or Primary Owner, for a Claude Team or Claude Enterprise plan.